A team lead maintains a Python codebase where a function called `read_document` follows the house naming style. She'd like Claude to see a more telling label when the function is offered on the team's Model Context Protocol (MCP) server, and she is about to rename it across the project.

No rename is needed. In the MCP Python SDK, the tool's name comes from the `name` argument of the `@mcp.tool` decorator, and it doesn't have to match the Python function name. This version 1 example, where `mcp` is a `FastMCP` server, `Field` comes from Pydantic and `docs` is a dictionary, exposes `read_document` as a tool called `read_doc_contents`:

```python
@mcp.tool(
    name="read_doc_contents",
    description="Read the contents of a document and return it as a string."
)
def read_document(
    doc_id: str = Field(description="Id of the document to read")
):
    return docs[doc_id]
```